**Claude and image analysis**

Claude, from Anthropic, can analyze images by interpreting their content. Two examples of the help it provides are analyzing chart data and describing what an image depicts. A person with a picture of a chart can ask about the data in it, and a person with another kind of image can ask Claude what it shows.